Structured interaction is one of the key benefits of tool use, the feature through which Claude obtains outside information from an application. The term means that Claude knows exactly what information it needs and how to ask for it. With a current-weather question, for example, Claude requests weather data for the specific location, which the developer's server can then fetch.